**Choosing `group_by[]` for the legacy Claude API cost report**

`GET /v1/organizations/cost_report`, part of the legacy Usage and Cost API, splits each daily bucket into cost items according to the optional `group_by[]` query parameter. It accepts any subset of two values, `"description"` and `"workspace_id"`. Once at least one is given, a bucket's `results` list may hold multiple items. The choice also decides which fields contain data.

**You only need what the organization spent per day.** Leave `group_by[]` out. Expect `description`, `cost_type`, `model` and `workspace_id` to be `null`.

**You need to know what kind of usage the money went to.** Group by `"description"`. This fills `description` and `cost_type`, which is one of `"code_execution"`, `"session_usage"`, `"tokens"` or `"web_search"`.

**You need costs by model, service tier, speed or context window.** None of these is a `group_by[]` value, so group by `"description"` here too. For token costs it fills `context_window` (`"0-200k"` or `"200k-1M"`), `service_tier` (`"batch"` or `"standard"`), `speed` (`"standard"` or `"fast"`), `token_type` and `model`. These five fields stay `null` for non-token costs such as web search. `model` has one more exception: it is `null` for token costs that have no model ID.

**You need to attribute costs to Workspaces.** Group by `"workspace_id"`, which returns the ID of the Workspace that each cost is associated with. Costs of the default workspace carry `null` even in a grouped request, so the meaning of a `null` depends on whether the request grouped by workspace.

**You need the kind of usage within each Workspace.** Include both values, since any subset is allowed.